Sending raw data with the Zoom Video SDK for Linux involves a separate class for each kind of media. Per the API reference in the partner-built Zoom plugin for Claude, raw audio goes out through `IZoomVideoSDKAudioSender`, raw video through `IZoomVideoSDKVideoSender`, and raw share data through `IZoomVideoSDKShareSender`. Share audio has both a sender and a source of its own, named `IZoomVideoSDKShareAudioSender` and `IZoomVideoSDKShareAudioSource`. All five are grouped together under the heading Senders.